**What numbers did World Wide Technology report for quoting with Claude? I'd like to know whether this was company-wide or just a trial.**

It was an early pilot on a few programs. Anthropic's case study of World Wide Technology (WWT) says the sales operations team built Claude automations that work across supplier platforms and WWT's own systems, starting with routine quotes. In the pilot they prepared 300 to 400 quotes a month. A quote that had taken an advisor 20 to 30 minutes to assemble was ready for that advisor's review in about 5 minutes. The case study headlines the result as "75% faster" to prepare a routine quote for review, so the figure covers preparation, and an advisor still reviews the quote.